**Which variable do I call after tagging a conversation for tracing in C#?**

Call the one that came back from the tagging step. Suppose a tutoring app wants every Claude API call in one student's dialogue marked `"conv_42"` in its OpenTelemetry traces. The Anthropic C# SDK attaches the ID to a client returned by `WithOptions`, so `Messages.Create` is invoked on `conversation` and not on the original `client`. The ID itself goes in `ConversationId`, a member of `OpenTelemetryRequest`.

```csharp
AnthropicClient client = new();

var conversation = client.WithOptions(options => options with
{
    OpenTelemetryRequest = new() { ConversationId = "conv_42" },
});

var message = await conversation.Messages.Create(parameters);
```